# Deferral and caching for tools defined in a message

A tool on the Claude API is *deferred* when its entry sets `defer_loading: true`. The beta `inline-tools-2026-09-15` adds a second place where a tool entry can live: an appended `role: "system"` message with a `tool_addition` block whose `tool` is `{"type": "tool_definition", "definition": {...}}`. The `definition` is a complete `tools` entry with name, description and `input_schema`, and it can describe a new tool or a changed version of a same-name tool. Three rules govern how this interacts with deferral and `cache_control`.

**Where a deferred tool belongs.** The deciding question is when you learn of the tool. One that is known at the first request goes in `tools` with `defer_loading: true` and is shown later by reference. One that turns up afterward is added by value, and it may still be deferred, with the flag inside `definition`:

```json
{"type": "tool_addition",
 "tool": {"type": "tool_definition", "definition": {
   "name": "export_chart",
   "description": "Render a chart from a saved query.",
   "input_schema": {"type": "object",
     "properties": {"query_id": {"type": "string"}}},
   "defer_loading": true}}}
```

**What `tools` must keep.** Leave at least one non-deferred tool in the array; a tool search tool satisfies this. When every tool is deferred, the request returns a 400 unless it both sends the `inline-tools-2026-09-15` header and has a `tool_addition` block in `messages`. That exception has a price: the first tool defined by value then costs one full cache miss.

**Where the cache marker goes.** For a tool defined by value, put `cache_control` on the `tool_addition` block or in the definition, but not in both places. A deferred definition, such as `export_chart` above, never takes `cache_control`.